Error 2 from `subscribeWithView` in a Zoom Video SDK app on Windows can be a timing problem. A participant who has just joined the session may have no video ready, so subscribing from the `onUserJoin` callback can come too early. The fix given by the Zoom plugin's singleton hierarchy guide, part of Anthropic's knowledge-work-plugins repository on GitHub, is to wait for the video status to change and move the subscription into `onUserVideoStatusChanged`.